**Which Claude models support 300k output tokens in batches?**

*We use the 300k output beta with Claude Sonnet 5.5 batch jobs. Can I assume Claude Sonnet 5.6 has it too?*

Don't assume so, because Claude Sonnet 5.6 is not among the models listed for it. The feature is a beta on the Message Batches API, enabled with this header:

```text
output-300k-2026-03-24
```

It allows up to 300k output tokens on Claude Opus 5.5, Claude Opus 5, Claude Sonnet 5.5, Claude Sonnet 5, Claude Haiku 5.5, Claude Opus 4.8, Claude Opus 4.7, Claude Opus 4.6, and Claude Sonnet 4.6. The published maximum output for Claude Sonnet 5.6 is 128K tokens, its synchronous Messages API limit. For batch jobs that need the 300k ceiling, choose a model from that list.